A food-truck locator's developer already keeps a Kubernetes Secret called `truck-tunnel` with a key named `token`, plus a certificate Secret with keys `cert.pem` and `key.pem`. She hopes to point Helm at both as they stand.

The names can stay, but the keys must change. In manual mode (`setup.enabled: false`), the Helm chart for MCP tunnels on Claude Platform, a research preview feature, finds credentials through two values:

```yaml
external:
  tunnelTokenSecretName: mcp-tunnel-token   # must contain key: tunnel-token
  serverCertSecretName: mcp-tunnel-cert     # must contain keys: tls.crt, tls.key
```

Secret names are configurable, so `truck-tunnel` can replace `mcp-tunnel-token`. The chart reads specific keys, though, and those are fixed. The token obtained from the Claude Console must be stored under `tunnel-token`, and the server certificate and its private key under `tls.crt` and `tls.key`.